Two developers share an office, and both run Windows with Git Bash installed. One uses Claude Code with a claude.ai account and sees Claude run PowerShell commands without any setup. The other works through Amazon Bedrock and never sees that happen.

The difference comes from the defaults for Claude Code's PowerShell tool, which lets Claude run PowerShell natively. On Windows with Git Bash, it is on by default for claude.ai and Console accounts. In Amazon Bedrock, Google Cloud's Agent Platform, and Microsoft Foundry sessions, it has to be enabled by setting `CLAUDE_CODE_USE_POWERSHELL_TOOL=1`, which is the fix for the Bedrock developer. The same variable works in the other direction. If the developer with the claude.ai account prefers not to have the tool, setting `CLAUDE_CODE_USE_POWERSHELL_TOOL=0` turns it off.